The draft-response skill belongs to the customer-support plugin in Anthropic's GitHub repository anthropics/knowledge-work-plugins. Its job is to draft a professional, customer-facing response. The draft is tailored to three things: the situation at hand, the relationship with the customer, and the communication context. The plugin itself is primarily designed for Cowork, Anthropic's agentic desktop application, and it also works in Claude Code. Users call the skill with the `/draft-response` command.